Thousands of expense line items need not pass in front of the model when the question is only who exceeded a budget. A script can narrow and total the data, or save it to files, and just its final output reaches Claude's context window. This is how results are handled in programmatic tool calling, which lets models such as Claude Sonnet 5.6 call tools from code on the Claude API and requires code execution tool version `code_execution_20260120` or newer.